`extra_usage_` is the prefix of the usage credit activity types in the Compliance API feed, `GET /v1/compliance/activities`. `extra_usage_billing_enabled` means usage credit billing was enabled for an organization. `extra_usage_credit_granted` means a promotional usage credit grant was claimed. Spend limits are covered by `extra_usage_spend_limit_created`, `extra_usage_spend_limit_updated` and `extra_usage_spend_limit_deleted`. Decisions on requests to increase a spend limit are `extra_usage_spend_limit_increase_request_approved` and `extra_usage_spend_limit_increase_request_denied`.